Jonas presses the button in his Claude Code mod's pane five times, edits the mod's JavaScript, and watches the count jump back to an older number. His button changes only the session value, and he planned to save to disk now and then.

His `session.start` hook calls a loader that copies the count from `$.store`, the store that lasts between sessions, into `$.state`, the reactive session state. That hook runs before the first prompt and again each time the module reloads. On every reload, the loader writes the stored value over the one in `$.state`, so unsaved presses disappear.

Saving on every change keeps the store from falling behind. Here `count` is the atom that names the `$.state` value:

```javascript
onPress: async () => {
  const saved = Number((await $.store.get('count')) ?? 0)
  await $.store.set('count', saved + 1)
  await update($, count, () => saved + 1)
}
```